**Which traces to open for neighbouring domains**

Under the instruction "Read the neighbours' tasks, not only this domain's", the fold step of Anthropic's single-agent-loop-kit lists three groups of traces to open after a subagent has become a skill and tools in the main agent. The first group is tasks in domains that share a tool with the folded subagent, even if they passed. The second is any task that got worse. The third is any task listed under "Paths that changed" in the comparison between this variant and the last one kept. The aim is to catch the fold's effect on neighbouring domains.